Building a customer onboarding portal, setting up a digital sales room, updating an action plan and tracking how far a client has come in onboarding are jobs that one Claude marketplace listing groups together. Its tagline reads: "Create customer onboarding portals and digital sales rooms, update action plans, and track client onboarding progress". That listing is the Valuecase App, which connects Claude to a Valuecase workspace.